For a quarterly review, a publishing house wants Claude costs for its fiction and poetry imprints, but only for editorial work. Its developer planned to run several reports and intersect them in code.

One request to the Usage and Cost Analytics API covers it, using project tag filters (beta, header `analytics-usage-cost-2026-08-24`). Values for the same key combine with OR, and different keys combine with AND:

```text
tags[claude_project][imprint][]=fiction&tags[claude_project][imprint][]=poetry&tags[claude_project][team][]=editorial
```

This returns usage where `imprint` is `fiction` or `poetry` and `team` is `editorial`.

A request can filter by up to 20 tag values in total, counted across all keys, and this one uses three. If the publisher later listed 18 imprints and 3 teams, the 21 values would return a `400` error. These keys and values are part of the URL and can appear in request logs.